**Handling each event once when history and live stream overlap (Ruby)**

A Ruby client that rejoins a Claude Managed Agents (beta) session reads events from two places, the listed history and the open stream, and it should not process one that it has already seen. The remedy is to remember identifiers. Load Ruby's set library with `require "set"`, create `seen_event_ids = Set.new`, and add the `id` of every event that `client.beta.sessions.events.list` returns. The membership test goes at the very top of the `stream.each` block, with the insertion right after it:

```ruby
next if seen_event_ids.include?(event.id)
seen_event_ids << event.id
```